`/notifications` is the Claude Code command to run, if your session has it, when you want the full text of a short-form configuration warning that appeared below the prompt. One such short form is `this model isn't recognized`. Should `/notifications` omit a warning that you saw in an earlier session, run `/status` and look in the **System diagnostics** section.